**The company I'm covering has several product lines. What does the initiating-coverage skill's report template want written about each one?**

For each major product, the template in Anthropic's anthropics/financial-services repository asks for five fields under the product name. Description says what the product does and its key features. Target Customers names who uses it and the use cases. Pricing Model explains how it is priced, including typical contract values. Competitive Positioning compares it to alternatives, and Traction gives customers, revenue and growth metrics.

These product entries sit in the Core Technology/Products section, which also includes a technology overview describing the core technology or platform and a product roadmap of future products or features in development.